**A Claude Project for feedback plus usage analytics**

A Claude Project in the Claude app can hold an uploaded feedback analysis together with usage analytics. Feedback shows what users say and usage data shows what they do, so having both lets Claude investigate places where the two disagree. An example question is: "Users complain about Feature X being slow, but our logs show it averages a fast response time. What's actually happening?"